**Q: Claude Tag is in our Slack now. Nobody knows what to ask it. Examples?**

Look at the Claude Academy tutorial "Tasks to try with Claude Tag in your workspace," which takes 9 minutes. It is a catalog of tasks to try handing to Claude Tag once it is in your workspace, so it fits the stage you have reached. Every task in the catalog comes with two things: the prompt that starts it and what comes back. That lets your team see how a request is worded and what result to expect before tagging Claude in Slack. For more ideas, claude.com also has the "Claude Tag use case library."